Calls and meeting notes, along with other insights, can be converted into intake items and then analyzed, prioritized and linked to portfolio items. The intake produced this way is described as carrying semantic and ontology meaning. This claim comes from the Claude marketplace listing for the Dragonboat plugin, where it appears under the heading for insights and feedback.